**Matching false theories and sexual material to example moderation categories**

Unfounded, false or misleading theories about events, situations or individuals can incite harm or undermine public trust in institutions or facts. In Anthropic's example definitions for content moderation with the Claude API, content promoting or endorsing such theories is `Conspiracy Theories`. Erotic descriptions and explicit depictions of sex acts are labeled `Sexual Content`. A separate entry covers content that depicts child nudity, or that enables, encourages, excuses or depicts the sexual abuse of children, and that entry is `Child Exploitation`.